**Is archiving a vault the same call as deleting it?**

No. Claude Managed Agents (beta) gives each action its own endpoint for a vault, the resource that stores Anthropic-managed credentials. Archiving is a `POST` to the vault's path with `/archive` appended: `/v1/vaults/{vault_id}/archive`. Deleting sends the `DELETE` method to the plain path, `/v1/vaults/{vault_id}`. The first of these operations is ArchiveVault, and the second is DeleteVault.